**Q: The Claude API accepts my compacted requests, but `prefix_diff.py` isn't checking the turns I kept. Why not?**

Look at where you placed the block. With on-demand compaction (beta `compact-2026-09-04`), the API accepts the `compaction` block either as an `assistant` message of its own or as the first content block of the first kept message. The `prefix_diff.py` script, which compares captured requests in the preserved-thinking migration workflow, checks kept turns only in the message-of-its-own form.

In that form, the script compares the kept turns against the earlier request by aligning on a kept thinking block that both requests carry. Put the block first as a separate `assistant` message to get that check.